**Listing agent jobs with AWS credentials**

Noor's insurance technology team reaches Claude through AWS, and her shell holds AWS credentials. A colleague's snippet for listing agent jobs calls `api.anthropic.com` with an API key, which doesn't match her setup.

On Claude Platform on AWS, Managed Agents deployments (beta) are listed at a regional AWS address, and the request is signed with curl's `--aws-sigv4` option:

```bash
curl https://aws-external-anthropic.$AWS_REGION.api.aws/v1/deployments \
    -H 'anthropic-version: 2026-10-21' \
    -H 'anthropic-beta: managed-agents-2026-04-01' \
    --aws-sigv4 "aws:amz:$AWS_REGION:aws-external-anthropic" \
    --user "$AWS_ACCESS_KEY_ID:$AWS_SECRET_ACCESS_KEY" \
    -H "x-amz-security-token: $AWS_SESSION_TOKEN" \
    -H "anthropic-workspace-id: $ANTHROPIC_AWS_WORKSPACE_ID"
```

The access key and secret go in `--user`, the session token in `x-amz-security-token`, and the workspace in `anthropic-workspace-id`. Noor sets `AWS_REGION` once, since it appears in both the hostname and the signing string. The version and beta headers match those of the direct Claude API call.